Eighty lines of home-made token handling sit in the nightly job of a laundromat payment app: fetch a credential, watch the clock, fetch another. The job only lists workspaces in the company's Anthropic organization.

Claude Platform's SDKs and the `ant` CLI already do this work through workload identity federation, which exchanges a workload's JWT for an access token. Given an `org:admin` federation rule created by a human in the Claude Console, the job sets:

```bash
export ANTHROPIC_FEDERATION_RULE_ID=fdrl_...
export ANTHROPIC_ORGANIZATION_ID=<org-uuid>
export ANTHROPIC_SERVICE_ACCOUNT_ID=svac_...       # optional
export ANTHROPIC_IDENTITY_TOKEN_FILE=/path/to/jwt  # or ANTHROPIC_IDENTITY_TOKEN
ant beta:organization:workspaces list
```

In SDK code, the client is constructed with no arguments and the Admin API is called under `client.beta.organization`. The exchange and the refresh before expiry are automatic. By default a JWT with a `jti` claim is accepted once, so the job must write a fresh one to the file before each new process and each refresh.